**Q: One variant at the far end of my range wouldn't regenerate. Does that kill the whole design-space-explore run? And will I hear anything while it works?**

The batch carries on. The `design-space-explore` skill in the Claude for Manufacturing plugin treats geometry failing to regenerate at a range extreme as expected: self-intersecting geometry or a feature that fails to rebuild happens routinely. Claude is told to report the failure for that variant, with what failed, and not to abort the batch. As for updates, the skill notes that CAD operations are slow. It treats variant generation in Autodesk Fusion as a long-running batch rather than a single blocking call, designed for progress reporting instead of silence until it finishes.